Tool definitions come first in the Claude API render order (`tools`, then `system`, then `messages`), at position 0. Adding a tool, removing one or changing their order mid-conversation therefore invalidates the whole prompt cache. Deterministic serialization, with tools sorted by name, prevents accidental reordering between requests. The `model` setting needs the same stability: caches are model-scoped, so switching to a different model partway through a conversation loses the cached prefix too.